Weather bulletins arrive at a marina's dock-office app as short strings from a feed. Today the developer splices each bulletin into the boater's question between home-made dashed lines, with "BULLETIN:" typed on top so the two can be told apart.

The Claude API has a document block for this, and the C# SDK builds it as a `DocumentBlockParam`. For raw text, its `Source` is a `PlainTextSource`, which receives the text as a constructor argument, as in `new PlainTextSource("The grass is green. The sky is blue.")`. The block's `Title` property names the document, for example `"My Document"`. The question becomes a separate `TextBlockParam` in the same list, and the document can have citations enabled.

```csharp
new UserMessageParam
{
    Content = new List<ContentBlockParam>
    {
        new DocumentBlockParam
        {
            Source = new PlainTextSource("Winds southwest 15 knots. Fog clearing by noon."),
            Title = "Harbor Bulletin",
            Citations = new CitationsConfigParam { Enabled = true },
        },
        new TextBlockParam { Text = "When will the fog lift?" },
    },
}
```